Teams that bring their own server certificate to an MCP tunnel in Claude Enterprise need it to meet the tunnel's certificate requirements. If it misses one, Anthropic turns it down, and the way out is to check the certificate and renew it with one that passes. In the proxy's log, this rejection reads `tls handshake failed` and returns with each request.